**I ported my tool loop to Claude message threads. As always, I append the assistant response and then the tool results, but the continue call errors. Why?**

That habit comes from stateless code, where you resend Claude's previous response yourself. A message thread (beta, Messages API) has already stored that response, and a continue request that starts with it returns an error. Never send a message the thread already has.

The new messages normally begin with a `user` message. In a chat, that's your next turn. In a tool loop, it's the message holding the `tool_result` blocks that answer the previous response's `tool_use`. Keep appending Claude's replies to your local history, since a replay needs them, but put only the messages that come after the reply in the continue request.